Comparing two large exported manuscripts, a technical writer named Ines sees the comparison command finish with exit code 1, yet Claude Code hands Claude a saved file of the full differences. Her linter also exits 1, but there Claude gets only a clipped excerpt.

The difference comes from how the Bash tool classifies results for its output limits. A command that exits 0 is a valid result. Exit code 1 can count as valid only for these commands: `grep`, `rg`, `egrep`, `fgrep`, `git grep`, `find`, `diff`, `git diff`, `test`, and `[`.

Her `diff` is on that list, so it could receive valid-result handling: roughly 30,000 characters inline by default, then a file path and preview. The linter isn't, so it counted as a failure, limited to roughly 10,000 characters.